`POST /v1/organizations/federation_issuers/{issuer_id}` updates a Workload Identity Federation (WIF) issuer, the record of an OIDC identity provider, in the Claude Admin API. An OAuth caller loses this ability for any issuer that backs a rule whose `oauth_scope` is neither `workspace:developer` nor `workspace:inference`, with `org:admin` and `workspace:manage_tunnels` as examples. Anthropic suggests considering a separate issuer registration for the bootstrap rule, which lets a workload manage WIF, so that issuers behind workspace-scoped rules remain open to API updates.